**Telling advisor consultations from ordinary child threads**

A roster in the Claude Managed Agents beta can list specialists alongside an advisor, the more capable model that the working model consults mid-turn, so one session may hold both ordinary child threads and advisor consultations. A cost report needs to separate them. Events label the advisor with the name `anthropic.advisor`, but the name is the weaker signal. For a thread already retrieved with the Python SDK, the reliable test looks at its agent's type:

```python
if thread.agent.type == "advisor":
    print(thread.id, thread.agent.model)
```

Platform advisor threads have a `thread.agent.type` of `"advisor"`.